The Patchstack plugin for Claude, which connects a JS/Node project to Patchstack, includes two skills. One is named "setup" and the other is named "next". The "setup" skill does the initial work of setting up Patchstack in the current project, while "next" is used afterwards to report where that setup stands and what single thing to do now.